An AI governance framework is, in the words of Anthropic's Enterprise AI Transformation Guide, "a critical component of any enterprise AI transformation." The guide's reasoning is that such a framework enables innovation while managing risk, using carefully designed policies that balance protection with productivity. It names four critical components of a framework: access controls, usage guidelines, quality standards, and compliance protocols.